A Safety Case Response in Enterprise Frontier Safeguards (beta) tells Anthropic whether your investigation found a violation. If you believe the Safety Case is wrong, respond with `no_violation`. Names, evidence and Transcripts don't have to be shared with Anthropic, but any information you choose to include becomes part of the Safety Case. The response is final: it closes the Safety Case, and you can neither change it nor add to it afterward.